Ten parallel researchers built from the same configuration need just one listing. In Claude Managed Agents (beta), a coordinator agent may spawn any agent on its roster repeatedly, with the session's cap of 25 child threads (idle ones included) as the ceiling. The Python SDK argument below, passed to `client.beta.agents.create()`, lists a previously created `researcher` agent a single time in `predefined_agents`, the roster:

```python
multiagent={
    "type": "multiagent_20261001",
    "subagents": {"type": "enabled", "predefined_agents": [researcher.id]},
}
```